**Q: My Meeting SDK bot has joined the Zoom call. Which calls come next to get at the media?**

A: Following the Meeting SDK Bot (Linux) guide in the partner-built Zoom plugin for Claude (anthropics/knowledge-work-plugins), the bot calls `CanStartRawRecording()` first and then `IMeetingRecordingController::StartRawRecording()`. After that it subscribes to raw audio and video. What happens to the data depends on your goal: the bot either writes the PCM audio and YUV video data itself or forwards it to an AI pipeline. The guide shows the bot's part of the sequence this way:

```text
Meeting SDK Linux bot
  -> join with retry
  -> CanStartRawRecording()
  -> StartRawRecording()
  -> subscribe raw audio/video
  -> write PCM/YUV or forward to AI pipeline
```